An application on Claude Managed Agents (beta) can give each tenant or user separate credentials, or have everyone draw on a common set. Either arrangement is valid, and the choice determines how many vaults you create: one per tenant or user, or one shared. Whichever layout you pick, `secret_name` is the key for an environment-variable credential and the server's URL is the key for an MCP credential in the vault.